A platform engineer wants a smaller ceiling on how much Claude Code reasons per request, because thinking tokens are billed as output tokens. A teammate set a numeric limit and saw no difference, so she wants to know when such a limit applies.

Claude Code reads the environment variable `MAX_THINKING_TOKENS`, which lowers the extended thinking budget on models that have a fixed thinking budget. For example:

```text
MAX_THINKING_TOKENS=8000
```

Adaptive-reasoning models ignore nonzero budgets, so a value such as `8000` does nothing on them. If the teammate's session runs an adaptive-reasoning model, that explains the result. On those models the control to use is the effort level, lowered with `/effort` or in `/model`. She should work out which kind of model each developer uses before choosing between the two controls.